`ZoomMtg` is the object that the Zoom plugin's Pattern 3 frontend example (anthropics/knowledge-work-plugins) imports from `@zoom/meetingsdk`. The example first calls `preLoadWasm()` and `prepareWebSDK()` on it. It then calls `ZoomMtg.init()` with `leaveUrl` set to `window.location.origin`, and with `patchJsMedia` and `leaveOnPageUnload` both set to `true`. The callback bodies are shortened below.

```javascript
import { ZoomMtg } from '@zoom/meetingsdk';

ZoomMtg.preLoadWasm();
ZoomMtg.prepareWebSDK();

ZoomMtg.init({
  leaveUrl: window.location.origin,
  patchJsMedia: true,
  leaveOnPageUnload: true,
  success: () => {
    // Join meeting
  },
  error: (err) => {
    console.error('Init error:', err);
  }
});
```